`added_scope_attribute` and `removed_scope_attribute` describe attribute-based changes on the `claude_insights_resource_access_updated` activity in the Claude Compliance API, the event for a member's delegated Smart Reports scope. Each names a directory attribute such as "department" or "cost_center". `added_scope_attribute` is unset when no attribute value was added, and `removed_scope_attribute` is unset when none was removed. The values themselves sit in two arrays: `added_scope_attribute_values`, written as the customer's directory carries them, and `removed_scope_attribute_values`.

```json
{
  "type": "claude_insights_resource_access_updated",
  "added_scope_attribute": "department"
}
```

Other fields of the activity are left out of this fragment.